**Two beta headers both seem to cover changing tools mid-conversation. Are they interchangeable?**

Only for some jobs. On the Claude API, you change tools partway through a conversation by appending a `role: "system"` message with `tool_addition` or `tool_removal` blocks, and the header you need follows from what the block does:

- **Naming a tool you already declared in `tools`**, to offer it or withdraw it: either `inline-tools-2026-09-15` or `mid-conversation-tool-changes-2026-07-01` works.
- **Writing out a tool's definition inside a `tool_addition` block**, for a new tool or a changed schema: this requires `inline-tools-2026-09-15`.

A system message that mixes the two, offering one tool by name and defining another, therefore needs `inline-tools-2026-09-15`. Platforms differ in which headers they take, so confirm support on the one you deploy to.